A progress update that starts as "working…" and later shows the result can be made by changing a message the bot already sent. Only the bot's own messages can be changed this way, and the Claude Code Discord plugin's tool for it is `edit_message`. Emoji reactions have no such ownership limit: any message can receive one by ID, using a Unicode emoji as is or a custom emoji written as `<:name:id>`. That job belongs to the `react` tool.